Automation of invoicing and related financial operations depends on having the required permissions, according to the Claude marketplace listing that offers it. The listing belongs to Zoho Invoice, and it states that, once those permissions are in place, the Zoho Invoice MCP connector can automate such operations.